An offboarding tool at an engineering consultancy should list the Claude add-ons that a former surveyor built. The developer passes the person's ID, gets zero results with no error, and concludes that leavers cannot be looked up.

They can. In the Plugins API for Claude Enterprise, `GET /v1/organizations/plugins` (scope `read:plugins`) accepts `owner_user_id`, an ID prefixed `user_`, and it finds a member's plugins even after that member has left the organization. A related filter, `owner_type`, takes `organization` or `user`.

Two behaviors can explain the empty result. First, an `owner_user_id` or `marketplace_id` that matches nothing in the organization returns an empty page instead of an error, so a mistyped ID fails silently. Second, these filters, `marketplace_id` and the `created_at` date filters all combine with AND, so a leftover marketplace or date filter narrows the list further. The developer should check the ID and remove the extra filters.